A data scientist has to send a client update and has been staring at an empty document for twenty minutes. Writing is not his core job, yet it turns up every day.

Brainlabs, where writing is a daily part of almost everyone's work, dealt with this by preloading Claude Cowork with two things: the company's style guide and each person's individual writing style. According to Anthropic's case study on the media agency, drafts come out around 80% of the way there in Brainlabs' voice, so employees do not start from a blank page. Global CEO Dan Gilbert said, "That's a real quality lift, especially for people whose core job isn't writing." At Brainlabs, someone in his position would begin from a draft that already follows the house style and his own, then finish the remaining portion himself.